**Why published registry data or publishing behavior might change**

A developer who publishes a Model Context Protocol server, by hand or from a GitHub Actions workflow, should know that data may be reset and breaking changes may arrive before general availability. The reason is that the MCP Registry is still a preview service. Problems encountered along the way belong in the issue tracker of the `modelcontextprotocol/registry` repository on GitHub, found at https://github.com/modelcontextprotocol/registry/issues.